**Stopping a runaway tool loop in Go**

Left at its defaults, a tool runner created with `client.Beta.Messages.NewToolRunner` in the Anthropic Go SDK has no ceiling on API calls. It sends messages, runs the tools that Claude requests and repeats until a stop reason such as `end_turn` or `max_tokens` finishes the conversation. To put a bound on that loop, give the runner a number of API calls after which it must stop. The setting is `MaxIterations` in `anthropic.BetaToolRunnerParams`, and its zero value is what makes the loop unlimited.

```go
runner := client.Beta.Messages.NewToolRunner(tools, anthropic.BetaToolRunnerParams{
	BetaMessageNewParams: params,
	MaxIterations:        10,
})
```